**Running a shell command or a skill from the Claude Code prompt**

Sometimes you want to run a command yourself and have Claude react to the result. Claude Code supports this with shell mode: the command runs directly, its output becomes part of the session, and Claude responds to it. The way in is an exclamation mark, `!`, typed at the start of the input. Calling up one of Claude Code's commands or a skill uses a different opening character, the slash `/`.